Agents working on a code modernization generate changes much faster than people can read each diff. To finish in an acceptable time, an organization needs a written, pre-agreed set of tiers that decides how much human review each change receives. That arrangement should be designed together with the reviewers and, where possible, slotted into the change-management process the organization already has. Anthropic's September 2026 article "How to prepare for AI-driven code modernization projects" calls it the promotion policy and makes it the third of six steps.